An amateur astronomer keeps a C# console program that asks Claude to tidy up observing logs. She has scattered print statements before and after each request just to confirm that it ran.

The Anthropic C# SDK emits OpenTelemetry spans, which are records of individual operations, and a tracer provider collects and exports them. Four chained calls build one:

```csharp
using Anthropic;
using OpenTelemetry;
using OpenTelemetry.Trace;

using var tracerProvider = Sdk.CreateTracerProviderBuilder()
    .AddSource("com.anthropic.sdk.csharp*")
    .AddConsoleExporter()
    .Build();

AnthropicClient client = new();
```

`Sdk.CreateTracerProviderBuilder()` starts the chain, `AddSource` subscribes to the SDK's spans, `AddConsoleExporter()` prints each span to the console, and `Build()` returns the provider, which is held in a `using var` declaration. Order matters: register the provider before the first call that should be traced, so in her program this block goes above the code that sends the first log to Claude.